**Building a thin HTTP wrapper. List the per-account routes for WIF service accounts, verbs included.**

For Workload Identity Federation (WIF) service accounts in the Claude Admin API, on host `https://api.anthropic.com`:

| Path | Verbs |
| --- | --- |
| `/v1/organizations/service_accounts/{service_account_id}` | `GET` reads, `POST` updates |
| `/v1/organizations/service_accounts/{service_account_id}/workspaces` | `GET` and `POST` manage explicit workspace memberships |
| `/v1/organizations/service_accounts/{service_account_id}/workspaces/{workspace_id}` | `DELETE` removes a membership |

Note that updates use `POST`, and that `DELETE` takes the workspace ID in the path. The `service_account_id` is the `svac_...` value. Membership in the organization's default workspace is implicit, so the workspace routes are for the other workspaces. Your wrapper must send the API version header and an `org:admin` OAuth bearer token, because Admin API keys in `x-api-key` aren't accepted on these routes.